**The Stopped state**

Stopped is the grey state in agent view, the research-preview screen that `claude agents` opens to show Claude Code background sessions. A row gets this state for one of three reasons: you stopped the session yourself with `Ctrl+X` or `claude stop`, something outside Claude Code ended the session's process, or the session ended while the background service was off.